In a long Claude API conversation, not every earlier message is necessarily compared when thinking blocks are validated on a preserved-thinking model like Claude Mythos 5.2 or Claude Haiku 5.5. The comparison of `messages` can begin partway through, leaving everything ahead of that point out. If a `prefix_diff.py` report says it compared from a later position, this rule is the reason. The position where the check restarts is the last threshold compaction block in the conversation.